A finding in a clinical note can be affirmed or denied, current or past, and about the patient or about someone else. Instead of packing those answers into a single label, one extraction scheme keeps three separate fields, named `presence`, `temporality` and `experiencer`. Each has a default value, and a field is filled in only when the note's wording shifts it away from that default; the others are left out. This is the assertion scheme of clinical-note-extract, a skill in the healthcare plugin of Anthropic's anthropics/healthcare GitHub repository.